Before writing to a charitable foundation, a development officer at a history museum wants to know what its finances look like and who runs it. He has a dozen possible funders to check this month.

The Granted plugin for Claude covers this kind of background work. According to its Claude marketplace listing, Granted lets users research 133,000 US foundations, with IRS 990 financials and key officers. The financials speak to his question about money, and the key officers speak to his question about people.

The listing names two tools that refer to funders, `search_funders` and `get_funder`. With Granted added to Claude, the officer could ask for the IRS 990 financials and key officers of each foundation on his list. The figure of 133,000 comes from the listing and refers to foundations in the US.